**Briefing: Claude Rearview Roadmap Review, December 2026**

Anthropic scheduled a live webinar called "Claude Rearview Roadmap Review: December 2026" for December 17, 2026. The one-hour session was set to run from 1:00 to 2:00 PM PT (Pacific Time). Steph Soderborg, who works in Product Strategy & Operations at Anthropic, was listed as the featured speaker.

*Purpose.* The webinar was planned as a retrospective. The Anthropic product team was to look back at what had shipped and explain what each change means for two groups inside an organization, its admins and its users.

*Anthropic's reasoning.* On the webinar page, Anthropic argued that an organization's rollout plan depends on knowing what has changed and what matters the most. It said that Claude ships every month across four areas: chat, Cowork, Claude Code and the Claude Platform. It also said that release notes "can't tell you which changes matter for your org."

*Format.* Alongside the look back at recent releases, Anthropic announced two specific elements for the hour. One launch was to receive a full live demo showing how it works end to end, and 15 minutes were reserved for open Q&A. The full demo was announced for a single launch, while the look back was to address each change that the team covered.